**Remote Control still connects from an SSH session in the Claude desktop app**

An organization turns Remote Control off on every employee computer, yet an SSH session started from the Claude desktop app connects to Remote Control anyway. The cause is where Claude Code is running: for Desktop SSH sessions it runs on the remote host, and the settings it reads are the remote host's, not the employee computer's. A deployment limited to employees' computers does not reach those sessions. The setting with this gap is `disableRemoteControl`.